**Feasibility review: three workloads proposed for Claude's code execution tool**

A platform team weighed three jobs against the limits of the Claude API's code execution tool, which runs Claude's code in a sandboxed container with Python 3.11, 1 CPU, 5 GiB of RAM and 5 GiB of disk.

**Churn model from a 200 MB CSV: approved.** CSV is a supported upload type, along with Excel (`.xlsx`/`.xls`), JSON and XML. The file is far below the disk size. The pre-installed pandas, numpy, scipy, scikit-learn and statsmodels cover the modeling, and matplotlib or seaborn can chart it.

**Checking derivations in Markdown lecture notes: approved.** Text files such as `.md`, `.txt`, `.py` and `.js` can be uploaded, and so can diagrams saved as JPEG, PNG, GIF or WebP. The container includes sympy and mpmath for the mathematics. Utilities are present too: tqdm, python-dateutil, pytz and sqlite3.

**Training on an 8 GiB dataset with an extra framework: rejected.** The data exceeds the 5 GiB disk. The framework is not among the pre-installed libraries, and it cannot be added, since a container without internet access has no way to install packages at runtime.

**Cost of the approved jobs.** Neither uses the web search or web fetch tools, with which code execution would be free, so the hourly price applies. Each organization receives 1,550 free hours per month and pays $0.05 per hour after that. The team estimated 1,900 hours across the whole organization, which leaves 350 billable hours, or $17.50 for the month.